A `404` from `GET /v1/organizations/connectors` does not always mean the path is wrong. List Connectors, part of the beta Claude Connectors API for Claude Enterprise organizations, answers as though it did not exist whenever the request lacks its beta header. Each call has to carry the `anthropic-beta` header with the value `ce-connectors-2026-09-16`. In curl, that is this line:

```bash
-H 'anthropic-beta: ce-connectors-2026-09-16'
```